**Anthropic Java SDK 2.73.0**

Released on 2026-10-15, version 2.73.0 of the Anthropic Java SDK had three API features. Messages gained the `speed` parameter and a `usage.speed` field. The thinking types listed in model capabilities gained `between_tools`. A Console organization's usage-tier spend cap began to be returned as a spend limit, and that limit is read-only.